Parallel Research is the second step of the `/research` slash command in the research-agent demo of Anthropic's claude-agent-sdk-demos repository. It tells Claude to spawn researcher subagents, the demo's agents that gather information from the web, for each subtopic. Each researcher should conduct 3-7 web searches, with a focus on authoritative, recent sources, which the command marks as 2024-2025.